The sell-side specifics step (2M-d) of the cold-start-interview skill, in Anthropic's claude-for-legal corporate-legal plugin, runs only if the attorney works sell-side at all. It asks who decides what goes into a data room, whether the attorney prepares a disclosure memo or issues log anticipating what the buyer will flag, and who on the business side (corp dev, CFO, functional heads) helps populate the data room. According to the skill, sell-side work is about anticipating the buyer's findings and managing information flow outward, not reviewing inbound documents, and this shapes how the diligence-issue-extraction skill behaves when sell-side context is set.